Building inspectors dictate their findings, and a property-management firm's app turns each dictation into a record with a room, a defect, and a severity. The firm's Claude organization already manages its own encryption keys. A new developer wants Claude Fable 5.2 to be held to the record's exact shape.

The feature she has in mind is structured outputs, which covers strict tool use (`strict: true`) and JSON outputs (`output_config.format`). In an organization with customer-managed encryption keys (CMEK), structured outputs aren't available for Claude Fable 5.2 or Claude Mythos 5.2, the same as for Claude Fable 5.1. Both forms are affected, so trading one for the other doesn't help.

For Messages API requests in that organization, she removes `strict: true` and `output_config.format`. The app then validates the output in its own code, confirming the three fields before it saves a record.